**Q: I'm new to administering Claude Code. A colleague holds a credential we need in our agent proxy profile. Do I really have to make her an owner just so she can add it? And would it be logged?**

She doesn't need the owner role. An organization owner can generate an agent proxy credential provisioning link, a one-time link that lets a teammate submit a credential into a target agent proxy profile without being an owner.

Generating the link is logged in the Compliance API activity feed (`GET /v1/compliance/activities`) as `ccr_agent_proxy_provisioning_link_generated`. The activity carries `link_id`, the link's identifier, and `profile_id`, the profile in which the submitted credential will be created (for example `"capp_01HX..."`). Her submitted credential takes traffic only after an organization owner enables it.